**Q: My understanding is that Zoom's `phone:master` scope reaches the actual recordings and voicemails, not only settings. Have I got that right?**

Yes. The classic OAuth scope `phone:master`, as listed in the partner-built Zoom plugin of Anthropic's knowledge-work-plugins repository, gives access to call content and call records for sub accounts' Zoom Phone data. Recording APIs include Download a phone recording, Get recording by call ID and Delete a call recording. On the voicemail side it has Download a phone voicemail, Get account voicemails and Delete a voicemail. Call records come through Get user's call logs and Delete a user's call history, and the list also contains Get User AI Call Summary Detail. Several of these APIs delete content rather than just retrieve it.